On a laptop, the crop-advisory service for a farming cooperative starts normally. Inside its new container it crashes with `ValueError` before making a single call to Claude on Amazon Bedrock.

The container has no AWS region. In the `anthropic` Python SDK 0.x, `AnthropicBedrock()` and `AsyncAnthropicBedrock()` warned and fell back to `us-east-1`. On 1.x they raise `ValueError` at construction. The SDK checks these places in order:

1. the `aws_region=` argument;
2. `AWS_REGION` or `AWS_DEFAULT_REGION`;
3. the region configured for the boto3 session or `aws_profile`.

The fix is to set `AWS_REGION` in the deployment or pass the region explicitly:

```python
client = AnthropicBedrock(aws_region=deployment_region)
```

The value should be chosen deliberately, never guessed. Hardcoding `"us-east-1"` is right only if the old implicit default was the region the service actually used.